SSH and WSL sessions in Claude Desktop follow only the fields on the Enterprise Admin Console's **Desktop 3P** pages and, in Claude Desktop 20.24353.0 or later, some variables in the `env` of the JSON on the **Claude Code** page. Feature switches and limits aren't among them. In 20.24353.0 or later, Code sessions outside SSH and WSL follow the variables that turn off a feature, such as `CLAUDE_CODE_DISABLE_BACKGROUND_TASKS`, and the timeouts and size limits, such as `BASH_MAX_TIMEOUT_MS`.